To turn PDF questions for Claude into a batch in Python, wrap each one in a dictionary with two keys. The key `custom_id` labels the entry, for example `"my-first-request"`, while `params` contains what an ordinary Messages API call takes: `model`, `max_tokens` and `messages`. The list of dictionaries then goes in the `requests` argument of the Message Batches API method `client.messages.batches.create`.

```python
import base64
import anthropic

with open("document.pdf", "rb") as f:
    pdf_data = base64.standard_b64encode(f.read()).decode("utf-8")

entry = {
    "custom_id": "my-first-request",
    "params": {
        "model": "claude-opus-5-6",
        "max_tokens": 1024,
        "messages": [
            {
                "role": "user",
                "content": [
                    {
                        "type": "document",
                        "source": {
                            "type": "base64",
                            "media_type": "application/pdf",
                            "data": pdf_data,
                        },
                    },
                    {"type": "text", "text": "What are the key findings in this document?"},
                ],
            }
        ],
    },
}

client = anthropic.Anthropic()
message_batch = client.messages.batches.create(requests=[entry])
```